A place, in Claude Tag, is somewhere a bundle of access applies. There are four kinds: **Slack** (every connected workspace and channel), a workspace, a channel, or a group of channels matched by name. A bundle applies nowhere until places are added to it. Places can be added from either side, meaning the bundle's own page or a workspace's or channel's page. Attaching to channels by name requires an Owner in the Claude organization.